`reply_mode` says how Claude takes part in a Claude Tag Slack channel. In the Anthropic Terraform provider's `anthropic_beta_claude_tag_slack_channels` data source, its options are `always_awake`, `automatic`, `mention_only` and `thread`. Only a channel stores one and no settings level passes one on, so it is always null on a workspace. Null on a channel means the channel stores none yet; Claude then follows the reply mode chosen in Slack, if one was, and otherwise `automatic`. A stored reply mode can be changed but never cleared.

```hcl
data "anthropic_beta_claude_tag_slack_channels" "example" {
  slack_workspace_id = "T0123ABCD"
}

output "reply_modes" {
  value = data.anthropic_beta_claude_tag_slack_channels.example.items[*].settings.reply_mode
}
```